**Decision guide: choosing a freshness category and window for a legal-builder-hub skill**

Community skills for legal-builder-hub, a plugin in Anthropic's claude-for-legal repository, describe their bundled legal references with frontmatter fields. `freshness_category` names the kind of content, and `freshness_window` says how long the author's verification is good for. These questions lead to a value for each.

**What does the skill bundle?**
- Rules, statutes or agency guidance belong in `regulatory`, because they move fast.
- Court rules, filing procedures or forms tied to procedure belong in `procedural`.
- House style, formatting templates or clause libraries belong in `stylistic`.
- Historical references, bar exam outlines or doctrinal primers that change over years may belong in `stable`.

**Is it really stable?** The hub's freshness guide says to use `stable` rarely. It fits the text of a doctrine, such as the elements of promissory estoppel, or the structure of a framework, such as the shape of the FRCP discovery timeline. It does not fit specific rule text, thresholds, forms or procedural deadlines, even when the doctrine behind them is stable, because the bundled artifact is what goes stale. In doubt, the answer is not stable.

**Torn between two categories?** Take the narrower, faster-moving one.

**How long should the window be?** The defaults are 6 months for regulatory or statutory content and 12 months for procedural or stylistic content. List the URLs you checked in `verified_against` so that users can confirm the content themselves.

**Will your window be the one applied?** Not always. Users set their own freshness thresholds at cold-start, the hub's first-run interview, and those can be tighter than yours. The tighter of the two wins, so the author's value is a ceiling, not a floor.